`claude mcp add` registers Asana's V2 MCP server with Claude Code. The Asana plugin's `/asana-setup` command prints the full form, which the user runs in their own terminal:

```bash
claude mcp add --transport http \
  --client-id YOUR_CLIENT_ID --client-secret \
  --callback-port 8080 \
  asana https://mcp.asana.com/v2/mcp
```

It selects the `http` transport, passes the Client ID from the user's Asana OAuth app in place of `YOUR_CLIENT_ID`, leaves `--client-secret` without a value, sets the callback port to 8080, and names the server `asana`.